"Always ask" in Claude is scoped to one connector tool: the one you set it on. It has Claude request approval before using that tool, but it does not cover the information the tool reaches. Claude may be able to fetch the same information without asking, through another tool in the same connector or in a different connector. Where other tools can reach it, set each of them to "Always ask" as well, if they offer the option. The setting is rolling out gradually on paid plans.